Getting a yes or no from the organization's own service before Claude acts on content means running an HTTPS service, either in-house or through a security vendor, which developers build to evaluate every incoming request. This AI security server rules on governed prompts. It also rules on tool calls once **Validate tool calls** is turned on, and a beta capability extends it to details of some uploaded files. Claude Enterprise organizations get this inline enforcement through Inference hooks.